A platform engineer has a brand-new feature to build on Monday and only a quick question about existing code on Tuesday. Anthropic's Feature Development Plugin supports both. For new features, it recommends the full 7-phase workflow, started with a command and a description:

```bash
/feature-dev Add rate limiting to API endpoints
```

The workflow then guides her through all seven phases. For a single task, she can invoke one of the plugin's three agents manually in natural language. The README gives one example each for exploring a feature, designing architecture and reviewing code:

```
"Launch code-explorer to trace how authentication works"
"Launch code-architect to design the caching layer"
"Launch code-reviewer to check my recent changes"
```